A weather-station network uses Claude to run firmware builds. When a build breaks, Claude sees an empty result and has nothing to work with, because the developer's handler captures only normal output and throws away the error stream.

Each call to Claude Platform's bash tool is one round trip with four steps. Claude sends a `tool_use` block holding the `command`. The application executes it in its bash session. The application then returns the output in a `tool_result` block, and that output should contain stdout and stderr together. Finally Claude either asks for another command in the same session or answers in text. For the firmware agent on `claude-opus-5-6`, combining both streams into the `tool_result` gives Claude the compiler's error messages before it chooses its next step.